**Q: I skimmed the claude.com changelog and saw something about Claude Code mods and read-only calls. What changed?**

The entry, filed under the Plugins feature, announced that a Claude Code mod can now see when a tool reports its call as read-only. A mod acts through hooks, the code it attaches to events such as `tool.check`, and the change gives such a hook a way to split tool calls into two groups. Calls that the tool reports as read-only can be let through, and for the rest the hook can ask a person. The entry's title states it this way: "A mod can now let read-only tool calls through and ask a person about the rest."